**I'm writing error handling for archiving MCP tunnel certificates on the Admin API. Beyond the usual HTTP failures, is there a specific code to check, and where does it show up?**

There is one listed code: `sandbox_egress_restricted`, returned with HTTP status 403. The Claude Admin API's Archive Tunnel Certificate endpoint (`POST /v1/organizations/tunnels/{tunnel_id}/certificates/{certificate_id}/archive`) reports it in the response body as the value of `error.details.error_code`, so read that field to identify it. The general HTTP errors, which any method can return, are possible as well and need handling too. Because this beta endpoint is deprecated and will be removed after a migration window, new integrations should target `/v1/tunnels` on the Claude API.